**Claude Inside the Controls of a Regulated Firm: JPMorganChase**

Anthropic's November 9, 2026 article on JPMorganChase describes controls at three points: where Claude Code runs, who may use which model, and how code ships.

The first control is the environment. Claude Code runs in controlled environments on the firm's own infrastructure, and one of them is Devspace, JPMorganChase's containerized development platform. The stated intent is to prevent agents from getting direct access to employee credentials or internal systems.

The second control governs access. JPMorganChase widens access in stages. When Anthropic releases a new Claude model, it goes through the firm's own approval process before anyone at the firm can use it.

Shipping is the third. Every change is checked by thousands of automated tests and approval gates. An automated gate returns one of two results, a hard pass or a halt, and the pipeline enforces that result. The consequence, in Anthropic's words, is that "Claude can't sign off on its own work." People remain accountable for every production change.

Anthropic tied these controls to its own plans. It said that over the past year JPMorganChase's use of Claude had grown from software engineering to cyber defense to tools for financial advisors, and that the firm's requests were shaping what Anthropic builds for other regulated institutions. Anthropic described its aim in one sentence: "Claude working inside the controls of one of the world's largest financial institutions is what we are building toward."